Code samples that import from `@modelcontextprotocol/sdk/...` were written for v1 of the Model Context Protocol (MCP) TypeScript SDK and do not apply to v2, whose package is `@modelcontextprotocol/server`. For that reason a single project should use one version and not combine them. The warning, worded "Don't mix the two in one project", is given in the mcp-builder skill in Anthropic's anthropics/skills GitHub repository.